Values that a bash script pulls from a Claude Code plugin's YAML frontmatter with `grep` and `sed` arrive as strings, whatever type they represent. An on/off flag is therefore checked with a string test, `[[ "$ENABLED" == "true" ]]`. A number is validated before any numeric comparison:

```bash
# Validate it's a number
if [[ "$MAX" =~ ^[0-9]+$ ]]; then
  # Use in numeric comparison
  if [[ $MAX -gt 100 ]]; then
    # Too large
  fi
fi
```

Here `MAX` holds the text of a `max_value:` field. Anthropic's plugin-dev toolkit shows both techniques in the plugin-settings skill's reference on parsing `.claude/plugin-name.local.md` files.